Sailors on long ferry crossings lose signal for hours, so a crew logbook app rewords short entries with Apple's on-device model, which is fast, private and available offline. A new request has arrived: digest a whole season of logs and look up current port notices on the web. The on-device model is sized for lightweight tasks, and this one calls for Claude, which suits larger context, frontier reasoning, and server-side tools such as web search and code execution.

Claude for Foundation Models, a Swift package in beta for the OS 27 betas, uses the same `LanguageModelSession` API, so the switch is the `model:` argument:

```swift
let claude = ClaudeLanguageModel(name: .sonnet5, auth: auth)
let session = LanguageModelSession(model: claude)
```

The app decides which model each session gets. Server-side tools are set through the initializer's `serverTools` parameter, and Claude usage is billed to the developer's Anthropic account.